A PDF retrieved from a Claude Enterprise chat can keep its original name and still contain only extracted text. claude.ai stores some chat documents, including some PDFs and Word and PowerPoint files, as the text it extracted, and in that case the uploaded document is not available through the Compliance API. Images can likewise be processed copies of the uploaded bytes. Streaming the stored content, whatever form it took, is the behavior of Download file content.